**Q: Users page vs. Seats page in Claude for Government org admin: what's the difference?**

The Users page is about individual people, and the Seats page is about totals. On **Users** in the Claude for Government organization admin portal, an owner finds users, changes their role or seat tier, and checks their usage. On **Seats**, the owner sees how many seats of each tier the organization has and how many are currently in use.

A seat tier decides which models a member can use and how much. If you want to move an analyst to another tier, you could look at Seats to see how many seats of that tier are in use, then make the change for that person on Users.